**What a cma-sandboxes release creates**

A release of `cma-sandboxes`, the Helm chart for the Kubernetes recipe in anthropics/anthropic-cli, installs three groups of objects into its namespace:

- Under the name `cma-dispatcher`: a Deployment, a Service and RBAC (role-based access control) objects.
- Under the name `cma-sandbox`: a ServiceAccount, a SandboxTemplate and a SandboxWarmPool.
- The NetworkPolicies.

Together these make up the sandboxes of one environment.